"If we only send the new message now, can the `cache_control` markers go?" asks a developer of a genealogy assistant that discusses long family records over the Claude API.

They should stay. A message thread lets each call after a conversation's first upload only its new messages, but the thread caches nothing, and the model still reads the whole conversation on every call. Prompt caching does a different job: a cache read skips reprocessing the prefix, the unchanged opening part of the prompt. One removes the repeated upload and the other removes the repeated reading.

This also sets up the comparison. The developer keeps prompt caching on in both versions, the one with the thread and the one without, and credits the thread only with the improvement it adds on top of caching.